People on any paid Claude plan gained a way to use Claude inside an open Google document, spreadsheet, or slide deck when Anthropic announced a public beta on October 6, 2026. The product that brings Claude into Docs, Sheets, and Slides in this way is an add-on named Claude for Google Workspace.